# Code review: deploying the orchestration mode example as a shared service

**Change under review.** A team proposes to run Anthropic's Python orchestration mode example for the Claude API, unmodified, on a shared server. In this example `claude-opus-5-6` calls a tool named Workflow to fan tasks out to parallel subagents, and the agents run shell commands through a bash tool. The mode uses mid-conversation system messages, available on supporting models and platforms.

**Blocking: unsandboxed execution.** Nothing isolates the bash tool in this code. Whatever the model writes runs directly on the host, and fan-out puts several of these agents to work at once. That arrangement is meant only for a directory and environment the developer is comfortable exposing. A shared server is beyond local experimentation, so sandboxing must come first.

**Blocking: limits do not cover the session.** These lines from `run_workflow` show the queue cap:

```python
all_subtasks = normalize_subtasks(raw_subtasks)
subtasks = all_subtasks[:MAX_TOTAL_SUBTASKS]
dropped = len(all_subtasks) - len(subtasks)
```

`MAX_TOTAL_SUBTASKS` bounds one Workflow call, and `MAX_CONCURRENT` (set to 10) bounds how many subagents run simultaneously. Neither one counts across calls. Please add budget enforcement: keep a running total of subagents launched over the entire session and refuse any launch that would pass a hard cap. Without it, a runaway plan could exhaust our quota.

**Suggestion: richer plans, safely run.** As the snippet shows, a plan here is only a flat list of subtask strings. Production harnesses typically accept a short model-written orchestration program with branching, loops and reduce steps. If we adopt that, the program belongs inside an isolated interpreter.

**Verdict.** Changes requested on sandboxing and the session-wide cap.